On a university admissions site, a student programmer wants the Zoom chat window to pop open the moment a page loads, so she plans to put the call at the very top of her script. The `virtual-agent/web` skill in the partner-built Zoom plugin, found in Anthropic's knowledge-work-plugins repository, rules this out in its hard guardrails for the Zoom Virtual Agent web SDK.

Two rules apply. Calls to the SDK should be gated behind readiness, and the skill names two ways to do it: `zoomCampaignSdk:ready` or `waitForReady()`. The second rule reads "Do not call `show/hide/open/close` before SDK initialization."

Her plan breaks both rules whenever the call runs before the SDK has initialized. The fix is to move `open` behind one of the two readiness gates. The same goes for any later `show`, `hide` or `close` that she adds.